After restricting his company's Claude API keys to the office and production server addresses, Diego, the technical co-founder of a bookkeeping startup, asked himself whether the job was finished. One of those keys had been created long ago, and he was unsure whether the new restriction did anything about its age.

It does not. The IP allowlist in the Claude Console, a list of approved addresses outside which requests to covered services are refused, limits where a key works but not for how long. The old key's lifetime is unaffected by the list.

For that reason Anthropic recommends pairing an allowlist with one of two measures: a short key expiration or Workload Identity Federation. Diego can keep his list of addresses and add either one. This advice came with Anthropic's announcement of IP allowlists on November 5, 2026, when the feature was released in beta.